# Four assumptions to drop when a sandbox worker is your MCP client

Developers who already know MCP often bring expectations that do not hold for Claude Managed Agents (beta, header `managed-agents-2026-04-01`, Claude API and Claude Platform on AWS). The pattern in question has an `EnvironmentWorker` (Python, TypeScript, or Go SDK only) in a self-hosted sandbox connecting to a private MCP server. Each server tool is declared on the agent, for example a `claude-opus-5-6` agent, as a custom tool that the worker executes.

**"The agent will notice new tools on its own."** It will not. Tools are declared ahead of time. The worker asks the server for its list once, during startup, and has no means of adding tools to a running session.

**"The SDK helpers make every definition valid."** The client-side MCP helpers (`async_mcp_tool()` in Python, `mcpTools()` in TypeScript, `mcp.NewBetaTools()` in Go) keep the server's names and descriptions. Most schemas go through untouched. When a definition breaks a rule for `name`, `description`, `input_schema`, or the size of the `tools` array, renaming, trimming, or inlining is your job.

**"A server occupies one slot on the agent."** Each wrapped tool takes its own entry in `tools`, and the array stops at 256. The built-in toolset uses one entry. An agent with that toolset and nothing else beside wrapped tools has room for 255 of them, so a 300-tool server must be trimmed.

**"Whatever MCP can return will reach the model intact."** Content without a tool result equivalent, such as a resource link or an audio block, surfaces as an error. A tool error that the server itself reports is delivered as an error tool result, which the model can react to.